**Matching a secret to its credential kind in Managed Agents**

Consider an agent on Claude Managed Agents (beta) with three needs: one MCP server that uses OAuth, another MCP server that takes a fixed token, and a secret that has to appear in outbound requests. Each need corresponds to something a vault can store. The first calls for an MCP OAuth credential and the second for an MCP static bearer token. For the third there is the `environment_variable` credential. A vault is the Anthropic-managed store of credentials that a session receives through `vault_ids`.